**Self-test: true or false on the Claude SDK tool runner (beta)**

The tool runner is the SDK helper that calls the Claude API, executes your tool functions and feeds results back. A take-over is a denial made from the runner's loop: your code sends the assistant message and a `tool_result` for every call.

**1. In Go, `AppendMessages` lets you deny a call from the loop.**
False. Go's runner has no take-over. `AppendMessages` does not stop the tool, so approval logic has to live in the tool's handler.

**2. In Java, `runner.setNextParams(...)` prevents the pending tool function from executing.**
True. It is Java's take-over method, and it stops the function.

**3. In PHP, pushing the assistant message is enough to cancel the tools.**
False. The tools run unless every call receives a result:

```php
$runner->pushMessages(['role' => 'assistant', 'content' => $message->content], ['role' => 'user', 'content' => $toolResults]);
```

**4. In Python, `runner.append_messages(message, tool_results)` replaces execution.**
False. The function runs even after that call.

**5. In Python, `break` stops the function and needs nothing more.**
False. Exiting the loop does stop the function, but the call remains pending. Call `runner.close()` before leaving.

**6. You must hand-write the loop to know which message is final.**
False. The runner makes this simpler than a manual loop does. When Claude makes no further tool calls, iteration ends, and the message yielded last is the final response.

**7. Every SDK forces you to iterate turn by turn.**
False. Most provide a one-shot variant, for example `RunToCompletion()`, `runner.runUntilDone()` or `runner.until_done()`.